The markdown file written by the portfolio-rebalance-review skill in Anthropic's Claude for Financial Advisors plugin holds an Executive Summary and a drift analysis table. Other parts appear only if their steps ran: Risk & Scenario Analysis and Further reads (Step 2b, the platform analytics); the draft rebalance plan with its tax impact summary, followed directly by the before/after allocation comparison (Step 4); a model mapping table (Step 3); and the rebalance rationale memo, built from `templates/rebalance-rationale-memo.md` (Step 5). The file carries client portfolio and account data, so it is to hold what the review needs and nothing more.